Some Claude Enterprise organizations want to keep blocking denied prompts and tool calls while they test rules for the beta file checks in Inference hooks. Shadow mode would suspend that blocking, so the trial moves into the AI security server: it records the verdict that each file would have received, answers `allow` to the file frame (the verdict request for that file), and switches to real verdicts later. Watch for failures, because failed file frames count toward the circuit breaker, and prompt checks also stop when it trips.